Starting a new program in fibrotic disease, a discovery lead named Farid faces two questions. Which proteins are worth pursuing for this disease? And for the best candidates, which molecules are already known to act on them, and how strongly?

Two connectors in Claude for Life Sciences divide this work. Each links Claude directly to an outside database that Farid can query in natural language.

For the first question he uses Open Targets, which gives Claude access to the Open Targets Platform for identifying and prioritizing therapeutic drug targets based on disease associations. That produces his shortlist.

For the second he uses ChEMBL, which gives Claude access to a manually curated repository of bioactive molecules with drug-like properties, their biological targets and quantitative activity measurements. Farid can ask which compounds are recorded against a shortlisted target and compare their measured activity.